**Agent desk says `Pincode is not found`, code `30308`. Zoom Cobrowse SDK. Where do I look?**

Check which PIN the agent entered. According to the zoom-cobrowse-sdk skill in the partner-built Zoom plugin in Anthropic's knowledge-work-plugins repository, the agent desk often fails with `Pincode is not found` / code `30308` when its PIN rules for customer/agent demos are ignored. Those rules say the only user-facing PIN is the one delivered by the customer SDK event `pincode_updated`. If your UI shows a provisional or debug PIN from a backend pre-start record, stop displaying it. Show the `pincode_updated` value under one clear label such as "Support PIN", and use that same value for agent join.